Halfway through rebooking appointments, the scheduling agent of a veterinary clinic goes quiet on one step, and the developer has been restarting the run in the hope that it clears. The step is being held for an answer.

In Claude Managed Agents (beta header `anthropic-beta: managed-agents-2026-04-01`), a tool call is paused when its event carries `"evaluated_permission": "ask"`. Three event types can show that value: `agent.tool_use`, `agent.mcp_tool_use` and `agent.custom_tool_use`. The call keeps waiting until the client POSTs a `user.tool_confirmation` event to `/v1/sessions/$SESSION_ID/events`, naming the paused event's `id`:

```json
{
  "events": [
    {
      "type": "user.tool_confirmation",
      "tool_use_id": "sevt_abc123",
      "result": "allow"
    }
  ]
}
```

The `result` is `allow` or `deny`. A receptionist or the developer's own rule picks the answer, and `deny` is the reply when nobody is watching the run.